To avoid configuring single sign-on, SCIM directory sync, domain verification and groups again in every organization, a company using Claude can manage them one time from its parent organization, the entity that spans its Claude Enterprise and Claude Platform organizations. The admin console at admin.claude.com is where this happens, and Anthropic calls the feature centralized management. It was released in beta on November 5, 2026.